**`workspace_changed_concurrently`**

`workspace_changed_concurrently` is an HTTP 409 error code of the Claude API's beta Update Workspace endpoint (`POST /v1/organizations/workspaces/{workspace_id}`). It is returned when another request changed the Workspace, so this request left the setting named in `field` as it is. The error's `message` says which of the request's other changes are in place. Read the Workspace afterward, and send the request again if you still want the change.